A genealogy service gives Claude Fable 5.2 (`claude-fable-5-2`) two very different jobs. One reconstructs a family's migration from dozens of parish records; the other tidies the spelling of place names. The developer pasted "don't overthink this" into the second prompt, hoping for shorter waits and a smaller bill.

Claude Platform has a direct control for this: the effort parameter, which governs thinking depth, latency and cost. It matters on Claude Fable 5.2 because adaptive thinking, where the model decides how much to think, is always on and can't be disabled. Effort is how a developer steers it.

Anthropic's advice is to choose a level for each workload. The Claude API default for Claude Fable 5.2 is `high`. The developer can leave the migration research at that default and pick a separate level for the place-name job, using the Effort page in the Claude Platform documentation.